A department finance administrator is drafting a three-year budget for a physics group and asks whether a low introductory price can be copied into every year. For Anthropic's Claude Team plan for scientists, it cannot.

The promotional pricing, $0 per month for Standard seats and $15 per month for Premium seats, is for verified research groups and applies for 12 months from sign-up. After those 12 months, seats renew at the then-current price for the plan, and Anthropic says it will notify admins before that happens. Two more conditions affect her spreadsheet. The listed prices don't include applicable tax, and they may change at Anthropic's discretion. She can enter the promotional figure for the first 12 months once verification at sign-up confirms it, add tax separately, and mark the later years as undetermined.